A 400 error on creating a Claude Managed Agents (beta) session can come from an MCP server that the environment's `limited` networking does not permit. The server may be declared by the session's own agent or by another agent that it can delegate to. The failure occurs when the server's host is not covered by `allowed_hosts` and the environment's MCP access flag is `false`. Two fixes exist: list the host, as in the Python snippet below, or set that flag, `allow_mcp_servers`, to `true`.

```python
"networking": {"type": "limited", "allowed_hosts": ["mcp.example.com"]}
```